**Q: I'm writing a thin HTTP wrapper for the Claude API call that fetches a vault credential. Which headers does it define, and what types are they?**

The beta Retrieve a Credential endpoint (`GET /v1/vaults/{vault_id}/credentials/{credential_id}`) defines three headers, all marked optional:

- `anthropic-version`, a string.
- `anthropic-beta`, an array of `AnthropicBeta` values.
- `anthropic-workspace-id`, a string.

Only `anthropic-beta` is typed as an array, so your wrapper should allow more than one value there. Anthropic's sample requests all send `anthropic-version: 2026-10-21` and `anthropic-beta: managed-agents-2026-04-01`. The Claude Platform on AWS sample also sends `anthropic-workspace-id`. Authentication is sent in addition to these three; the sample request to `api.anthropic.com` uses `Authorization: Bearer $ANTHROPIC_API_KEY`.